**Q: I assumed fast mode in Claude Code has a one-off caching cost and then I can toggle it freely. Also, I didn't toggle anything when I got rate limited, so that shouldn't count, should it?**

Both assumptions are off. Fast mode and standard speed hold separate prompt caches, and that stays true after the first activation. Every later toggle reads uncached any part of the conversation that the speed you're switching to hasn't cached, so further toggles can carry a cost too.

Automatic speed changes are treated the same way as manual ones. When Claude Code falls back to standard speed after a rate limit, that counts as a toggle, and its later return to fast mode counts as another.